**Once supplier quotes come back, what does Claude for Manufacturing actually do with them?**

In Anthropic's Claude for Manufacturing plugin, returned bids are handled by steps 11 to 13 of the `supplier-quote-request` skill, which are laid out in its reference file `bid-comparison.md`. Step 11, "Ingest each bid", puts every returned bid into one record shape, defined in `shared/contracts/supplier-bid.md`. Step 12, "Compare, in code", computes the comparison from those records. Step 13, "Recommend, then record the buyer's decision", offers a recommendation and leaves the decision to the buyer. The format that the quote package asked suppliers to use is described separately, in `bid-comparability.md`. The plugin is a reference implementation, provided AS IS and not actively maintained.